**`setting_sources` (Claude Agent SDK for Python)**

`setting_sources` is a `ClaudeAgentOptions` field of type `list[SettingSource] | None` that controls which filesystem settings load. At its default of `None`, the CLI defaults apply and all sources load, except that only the user and project sources load when `skills` is set. An empty list disables user, project, and local settings. Endpoint-managed policy loads regardless of the value, and server-managed settings are fetched when the session authenticates with an organization credential on an eligible configuration.

```python
from claude_agent_sdk import ClaudeAgentOptions

options = ClaudeAgentOptions(setting_sources=[])
```